**Q: When Ask Claude in Claude for Government writes up a support case for me, what ends up in the text? I'd like to know before I paste it anywhere.**

The draft can include information that Claude read from the admin portal while answering you. Each email address that you didn't type appears as the placeholder `[email address]`. That substitution covers only the addresses you didn't type yourself.

Read the draft over before sending. Ask Claude, the administrators' question panel, doesn't submit the case. You send it by clicking **Copy and open Support** and pasting it into Anthropic's support chat. That chat is outside the Claude for Government FedRAMP High boundary, so the pasted text leaves the boundary.